**Claude Tag and the missing usage category**

Claude Tag responded within 90 seconds when an Anthropic team member asked in a public Slack channel whether a dashboard included a new usage category. In that time it explained how the data was defined, confirmed the new segment was missing, proposed a fix, and drafted a PR (pull request). A data scientist reviewed and approved the change, after which Claude merged the PR and refreshed the dashboard. Anthropic's data team gave this example in its August 13, 2026 article.